A malicious client could hand an MCP authorization server a URL for a private administration endpoint and have the server request it. To guard against this, the server should check URLs before fetching them, cap how large a response may be, put a timeout on each request, and throttle its outbound requests. These four steps are the SSRF (server-side request forgery) protections that SEP-991 sets out for OAuth Client ID Metadata Documents, which use HTTPS URLs as client IDs. SEP-991 is a Model Context Protocol proposal created on 2025-07-07.